On a freshly set-up computer, the very first thing the owner of a pottery-marketplace startup did with Claude Platform's `ant` CLI was an admin sign-in under a profile called `admin`. The task is done, and she has no earlier profile to return to.

Cleanup depends on whether another profile exists. With none, this command revokes the tokens on the server and removes every profile and credential, so `admin` doesn't stay active:

```bash
ant auth logout --all
```

Someone who does have another profile switches back to the one that was active before, for example:

```bash
ant profile activate default
```

After switching back, the `admin` profile keeps its credential on disk. If the next admin session won't need it, `ant auth logout --profile admin` revokes its tokens on the server and deletes the credential.